**Validating whatever a synchronization would read**

To check the same branch that synchronizing a plugin marketplace would use, usually the repository's default branch, supply only the public github.com `https://` address. In the Python SDK for the Claude Enterprise Plugins API:

```python
import anthropic

client = anthropic.Anthropic()

report = client.organization.plugin_marketplaces.validate_repository(
    repository_url="https://github.com/example-org/claude-plugins",
)
```

Targeting another branch, or one commit by its full 40-character SHA, takes the optional `ref` field next to the required `repository_url`. Expect the report's `ref` to be `null` after an unnamed default-branch read, a SHA-based check or an archive upload; a branch you named is echoed back.